**Q: What routing mistakes should I avoid when choosing between the Zoom REST API and Zoom MCP?**

The "APIs vs MCP Routing" guide in the partner-built Zoom plugin for Claude, part of Anthropic's `knowledge-work-plugins` repository, sets three routing guardrails. Two are prohibitions. Do not route deterministic backend automation to MCP only, and do not route AI-agent tool discovery tasks to REST only.

The third is a preference: choose hybrid routing when both deterministic backend operations and AI-driven interactions are required. In the plugin's terms, hybrid means using the `zoom-rest-api` and `zoom-mcp` skills together. Both prohibitions turn on the word "only", since they warn against making the ill-suited side the sole route for that work.